**`created_by` and `execution_identity` on a Bedrock session**

`created_by` and `execution_identity` express identities as AWS IAM roles in Anthropic's example Managed Agents session on Amazon Bedrock, returned by the Claude API's beta Archive Session endpoint. The first has type `role_actor` and holds an `arn` and a `role_id`. The second has type `aws_role` and holds a `role_arn`.

```json
"created_by": {
  "arn": "arn:aws:iam::111122223333:role/ExampleRole",
  "role_id": "AROAEXAMPLEID",
  "type": "role_actor"
},
"execution_identity": {
  "role_arn": "arn:aws:iam::111122223333:role/ExampleRole",
  "type": "aws_role"
}
```